**Q: I've got a service account's ID and would love to show something human-readable in my Terraform outputs. What identifying details can the Anthropic provider give me?**

The Anthropic Terraform provider's `anthropic_service_account` data source returns three read-only Strings that fit. `id` is the ID of the service account, `name` is a slug identifier chosen by an admin, and `description` is optional free text, so an account may not have one. A service account here is a named non-human identity within your organization.

```hcl
data "anthropic_service_account" "example" {
  service_account_id = var.service_account_id
}

output "service_account_name" {
  value = data.anthropic_service_account.example.name
}

output "service_account_description" {
  value = data.anthropic_service_account.example.description
}
```

You supply the ID as `service_account_id`, the only required argument, and read the rest back.